Message-level events in a Claude API stream are the three event types whose names begin with `message_`. `message_start` contains message metadata and fires once at the beginning. `message_delta` carries message-level updates, and it contains the `stop_reason` and usage. `message_stop` marks the message as complete and fires once at the end. These three concern the message as a whole, unlike the `content_block_*` events, which concern a single block of content.